Exporting `ANTHROPIC_API_KEY` or `ANTHROPIC_AUTH_TOKEN` does not authenticate a Python program that calls Claude through Google Cloud, and exporting `ANTHROPIC_BASE_URL` does not redirect it. Google credentials are the sole means of authentication on that path. The class that ignores all three variables is `AnthropicGoogleCloud`, which the Anthropic Python SDK provides for Claude Models on Google Cloud (Anthropic managed).